`files.data` is the collection that a TypeScript loop walks to save the outputs of a Claude Managed Agents (beta) session. For each entry `f`, the loop skips anything not downloadable, downloads by ID, converts the response to a `Buffer` and writes it out. The file ID names the local copy, since `f.filename` is untrusted and must not serve as a path.

```typescript
import fs from "fs";

const outDir = `session_files/${session.id}`;
fs.mkdirSync(outDir, { recursive: true });

const files = await client.beta.files.list({
  scope_id: session.id,
  betas: ["managed-agents-2026-04-01"],
});
for (const f of files.data) {
  if (!f.downloadable) continue;
  const resp = await client.beta.files.download(f.id);
  const buffer = Buffer.from(await resp.arrayBuffer());
  fs.writeFileSync(`${outDir}/${f.id}`, buffer);
}
```